An architecture firm tells its design-brief software vendor to switch off the encryption key it had supplied for stored Claude conversations. The vendor makes the call, and the firm's IT contact replies that he'll disable the key in Google Cloud tonight as well.

The vendor should stop him. The firm is an end customer holding its own key and bucket under Enterprise Frontier Safeguards (EFS, in beta) on Claude Models on Google Cloud (Google managed). Those settings live on the firm's user profile and are changed with the data controls API, which is in beta. After a key or bucket is replaced, removed, or turned off through that API, its holder must keep it working in Google Cloud, because Anthropic still needs it for the data already stored. The holder here is the firm, so the vendor has to pass the requirement along.